Grace builds mobile backends and wants one saved setup for her staging work, with its own variables and install steps, plus a small fix to an older setup.

She does both in the Claude Code environment selector at claude.ai/code, the first control under the message box on the new-session screen. To add a cloud environment, she selects **New environment**, fills in the form, and selects **Add environment**; her new session then uses it. To edit the older one, she hovers over its row and selects the settings icon that appears on its right. When adding an environment or editing one of her own, the dialog's **Network access**, **Setup script**, and **Environment variables** rows each open that setting. After her last change to the existing environment, she saves with **Save changes**.